**Q: Go SDK, beta Bedrock namespace. How do I create an agent? I can't find a `Create` method.**

The method is called `New`. In the Anthropic Go SDK (anthropic-sdk-go), the beta call `client.Beta.Bedrock.Agents.New` creates an agent by sending POST /v1/agents. It takes a `context.Context` and an `anthropic.BetaBedrockAgentNewParams` value, with no ID argument between them. You get back two values: a pointer to `anthropic.BetaManagedAgentsBedrockAgent` and an `error`.

```go
// params is an anthropic.BetaBedrockAgentNewParams
agent, err := client.Beta.Bedrock.Agents.New(ctx, params)
if err != nil {
	return err
}
// agent is *anthropic.BetaManagedAgentsBedrockAgent
```

Watch the prefixes when you type these names: the input type begins with `BetaBedrock`, while the returned type begins with `BetaManagedAgentsBedrock`.